**Q: I expected `client.Files.Download` to hand me a stream of what my Agent Skill generated. What am I missing?**

One more call. Retrieving Agent Skill output in the Claude API C# SDK is a two-step job. First, `client.Files.Download(fileId)` takes the id of the file and returns a response. Second, you call `ReadAsStream()` on that response to read the content. The download call alone gives you the response object, and the stream comes from the second step.

Both pieces are outside the beta path: Agent Skills is a non-beta feature used through `client.Messages.*`, and the Files API types behind `client.Files` are in the `Anthropic.Models.Files` namespace.